**Reading who said what, and when, from a Zoom caption**

Text, speaker and time are the pieces that the partner-built Zoom plugin's Windows Video SDK example extracts from a live caption. The words are a `const zchar_t*`, copied only when non-null:

```cpp
const zchar_t* text = info->getMessageContent();
if (text) {
    msg.text = text;
}
```

Speaker names come from calling `getUserName()` on the null-checked `IZoomVideoSDKUser*` that `getSpeaker()` returns, and the time comes from `getTimeStamp()`. All three start from `info`, itself tested for null first, which is an `ILiveTranscriptionMessageInfo*`. The plugin belongs to Anthropic's knowledge-work-plugins repository.